**Q: I'm about to change how people get sorted into our organizations in Claude for Government. Can I check where one specific person would land without actually touching their account?**

Yes. On the tenant's Identity and access page, a tenant administrator can use **Preview routing**. Enter the person's email address and the tool shows how they would be routed. Nothing is changed by running it.

Routing is decided by routing rules, instructions that place a person who matches a condition into a particular organization. The preview has one limit: if the person already has an account, it tells you only which rule matches them. It does not say whether they would actually be moved to another organization or refused.